**Troubleshooting: SSO/SCIM email mismatch between Ping Identity and Claude**

**Applies to:** Claude Enterprise plans and eligible Console organizations, the only ones where SCIM provisioning is available alongside SAML single sign-on (SSO).

**Background:** An email mismatch between SSO and SCIM is a known issue with Ping Identity. SAML and SCIM each have their own email mapping, and it is critical that the two use identical attribute sources.

**Check the mappings in PingOne.** Open the SAML application for Claude and compare these two settings:

| Mapping | Field | Should map to |
|---|---|---|
| SAML (Attribute Mappings) | `email` | PingOne Email Address attribute |
| SCIM provisioning | `emails[primary].value` | PingOne Email Address attribute |

If either field points to a different attribute, change it so that both read from Email Address.

**Check the connection in PingFederate.** The SP (service provider) Connection should have been created from the SP metadata in the WorkOS setup flow, which is the SSO setup flow in Claude's Identity and access settings. Confirm that the Attribute Contract includes `email` and that the Adapter Mapping maps the email attribute to the person's primary email field.

**When to contact Support.** PingFederate deployments differ significantly by version and setup, so Claude's Support team provides PingFederate-specific guidance. For an unresolved problem with either Ping product, include your Ping environment details in the request. Configuration values are a separate matter: the ACS URL, Entity ID, and SCIM credentials are provided in the WorkOS setup flow and not through Support.